**Resolve Merge Conflicts (Claude Code VS Code extension)**

Resolve Merge Conflicts is a command of the Claude Code VS Code extension that puts a conflict-resolution request in the prompt box, the field where you write to Claude. Its button appears in two places: the **Editor Toolbar** of a conflicted file, and **Merge Changes** in Source Control. The command has no keyboard shortcut and requires extension version 2.1.331 or later.